Ground-truth labels are the expected answers against which an eval scores a model. To test whether they are correct, sample ten cases and work out each expected answer again independently. A well-known dataset is not exempt when it is used to evaluate a Claude application: widely used benchmarks routinely contain meaningful label error. Incorrect labels put a cap on the accuracy that can be measured, for reasons unrelated to the model.